The Anthropic sales team, reachable at https://claude.com/contact-sales, is the fallback contact for Enterprise Frontier Safeguards (EFS) approval of a whole-application user profile on Claude Platform. Use it if you don't have an Anthropic account team. If you do have an account team, ask them instead, both to request the approval and to follow up on a request that you already made.